An IT administrator at a small venture firm keeps an inventory of everything connected to Claude. For each connection she records which callable functions it adds, and the finance team has just asked for one that reads their books.

The request is for Ceviche MCP, which gives Claude read-only access to a team's records in Ceviche, a finance operations platform covering bills, approvals, and allocations across funds and entities. Its listing in the Claude marketplace names five tools:

- `aggregate`
- `describe`
- `fetch`
- `search`
- `whoami`

She enters those five names in her inventory. She can add one note that applies to all of them: the listing says every tool in Ceviche MCP is read-only, and that Claude cannot create, change, approve or pay anything.